**I'm defining a type for the items that the Claude API's List Memory Versions endpoint returns. Which fields does each one carry?**

Every element of `data` in this beta endpoint's response is a `memory_version` object with thirteen fields:

- Identity: `id` (a `memver_...` value), `type` (always `"memory_version"`), `memory_id` (`mem_...`) and `memory_store_id` (`memstore_...`).
- The change: `created_at`, `operation` (`created`, `modified` or `deleted`) and `created_by`.
- The memory's state: `path`, `content`, `content_sha256` and `content_size_bytes`.
- Redaction: `redacted_at` and `redacted_by`.

Allow for nulls in your type. The three content fields are `null` on deleted or redacted versions, `content` is also `null` in the `basic` view, and `path` is `null` only when `redacted_at` is set. `created_by` is `null` if no author was recorded, and both redaction fields are `null` on unredacted versions.